The `/workspace` volume of a session that was deleted, or that was lost in a restore, can be permanently deleted when self-hosted Claude Managed Agents on Kubernetes is upgraded from 0.16.0 or earlier to 0.20.0. Copy any files that you need out of those volumes ahead of time. The copy has to be made while the old release is still running.